`message.is_a?(Anthropic::MessageParam)` returns `false` in v2 of the Claude API Ruby SDK (API version `2026-10-21`). Matching through `when Anthropic::MessageParam` or `messages.grep(Anthropic::MessageParam)` continues to succeed. For an instance created with `.new`, `to_h` contains no `:role` and `message[:role]` is `nil`, while `message.role` gives the role as before.

```ruby
# Before
typed = messages.select { _1.is_a?(Anthropic::MessageParam) }
roles = typed.map { _1[:role] }

# After
typed = messages.grep(Anthropic::MessageParam)
roles = typed.map(&:role)
```